`hostPattern`, `pathPattern`, `skills-dir`, and the `owner/*` form of `repo` are Claude Code marketplace source values with a restricted scope. They are valid only in two policy lists that administrators write: `strictKnownMarketplaces`, the allowlist, and `blockedMarketplaces`, the blocklist. `hostPattern` and `pathPattern` are regular expressions, and Claude Code tests them against a marketplace source before fetching from it.

```json
{ "source": "hostPattern", "hostPattern": "^git\\.example\\.com$" }
```